# Design note: how tiers and conformance fit together for MCP SDKs

Each official Model Context Protocol (MCP) SDK is meant to carry a published tier under the SDK Tiering System. Responsibility for testing and for tiering is divided between two bodies.

The tests come from the Conformance Testing project (github.com/modelcontextprotocol/conformance), which owns the conformance suite. The MCP SDK Working Group does not author that suite. It works with the project to ensure that each official SDK runs the suite and publishes its results, uses the scores on which tier assignments depend, and tells the project where test coverage has gaps.

Tiering is operated by the SDK Working Group. The group reviews requests to advance, applies the relegation criteria, and keeps the published assignments up to date. Its consensus is enough to advance or relegate an SDK. Altering the criteria themselves needs that consensus and then approval by the Core Maintainers.

Three success criteria define what a working system looks like:

* Every official SDK has a published tier and a passing conformance run on its default branch.
* For each released specification version, Tier-1 SDKs ship support within the timeline their tier requires.
* Each advancement or relegation decision is recorded in GitHub Discussions with its rationale.

In the group's initial charter of 2026-04-28, a quarterly tier review appeared as a recurring work item championed by the WG Leads. Two dated items stood beside it. Per-SDK maintainers championed 2026-06-30 spec support across Tier-1 SDKs, which was then in planning for 2026 Q3. The WG Leads championed cross-SDK guidance for stateless transport adoption, which was in progress with a 2026 Q2 target.